Four things go into the quickstart session request for Claude Managed Agents (beta) in Java: a reference to an existing agent, an environment ID, the async tools setting and the title "Quickstart session". They are collected in a `SessionCreateParams` and submitted with `client.beta().sessions().create(...)`, after which `session.id()` reads the ID. The variables `agent` and `environment` come from earlier create calls.

```java
var params = SessionCreateParams.builder()
    .agent(BetaManagedAgentsAgentParams.builder().id(agent.id()).version(agent.version()).build())
    .environmentId(environment.id())
    .asyncTools(BetaManagedAgentsSessionAsyncToolsEnabledParams.builder().build())
    .title("Quickstart session")
    .build();
var session = client.beta().sessions().create(params);
System.out.println(session.id());
```